**Evaluation requirements in mcp-builder**

The mcp-builder skill from Anthropic's anthropics/skills GitHub repository sets six requirements for each question used to evaluate an MCP (Model Context Protocol) server:

- **Independent**: not dependent on other questions.
- **Read-only**: only non-destructive operations are required.
- **Complex**: requires multiple tool calls and deep exploration.
- **Realistic**: based on real use cases humans would care about.
- **Verifiable**: has a single, clear answer that can be verified by string comparison.
- **Stable**: the answer won't change over time.